**Federal baseline and state overlay compared**

The wage-hour-qa skill, from the employment-legal plugin in Anthropic's claude-for-legal repository, treats a back-pay question as two layers: the federal Fair Labor Standards Act (FLSA) and the law of the state involved.

| Topic | Federal layer, per the skill | State layer, per the skill |
|---|---|---|
| Regular rate | All remuneration for employment except the eight exclusions in 29 U.S.C. §207(e)(1)–(8); anything not excluded is in | Many states have different regular-rate rules |
| Overtime multiplier | Applied to the regular rate, which is more than the hourly wage | Many states have higher multipliers, such as daily overtime and double-time |
| Lookback | Set by the federal statute of limitations | Many states look back further |

Among the federal exclusions the skill lists gifts, premium pay, discretionary bonuses, expense reimbursements, retirement/insurance contributions, stock options meeting §207(e)(8) and profit-sharing plans meeting the DOL regulations. The federal layer also includes liquidated damages under 29 U.S.C. §216(b), equal to the unpaid back pay and so doubling it. The skill assumes by default that they apply, since the employer must prove to the court's satisfaction, under 29 U.S.C. §260, good faith and reasonable grounds to believe there was no violation.

State law can relate to federal law in two ways that Claude is told to flag: it compounds it with a higher cap, or replaces it with a different rate. The most frequent overlay hits, according to the skill, are California, New York, Massachusetts and Washington.

This variation shapes the skill's conversational, non-memo output. The researched rule appears in one paragraph with a pinpoint cite and currency note, followed by a flag for close calls or shifting law. One line notes any difference in the company's other jurisdictions and whether it is material. Each answer applies only to the jurisdiction identified, and many rules index or change year over year.